**Policy stored on the device versus policy Claude Code fetches**

An organization's Claude Code policy either sits on the developer's own machine or is retrieved by Claude Code from elsewhere. The retrieved kind is called server-managed settings. The on-device kind covers a policy pushed by MDM, such as a macOS configuration profile or a Windows `HKLM` value, and a `managed-settings.json` file in a system directory; these two together go by the term endpoint-managed settings.